Automatic escalation triggers, in the ip-legal plugin of anthropics/claude-for-legal, are conditions that cause an escalation no matter who the default approver is. The cold-start interview asks the user to name theirs and lists four common ones: the counterparty is a current customer or partner, the counterparty is larger or better-resourced, the assertion involves a patent, or the matter is likely to attract press.